**Shorter waits when returning to long Claude Code sessions**

People who used the Agent SDK or Claude Desktop saw the clearest gain when reopening very long, compacted sessions after the September 23, 2026 release. A separate improvement helped long sessions that had read many files: they came back sooner, with a restored file cache matching the files as they had been read. Both changes were resume-time improvements, and both shipped in Claude Code 2.1.281.